An HR operations manager named Aisha wants to try a scheduling tool with one department for a short while, using real staff records, and hopes the small trial can go without review. The use-case-triage skill in the privacy-legal plugin of Anthropic's claude-for-legal repository says that "Just a pilot" doesn't skip triage. A pilot that touches real user or employee data is subject to the same triggers as any other processing activity, so Claude is told to apply the same classification: PROCEED, PIA REQUIRED, DPIA MANDATORY or STOP. If a PIA (Privacy Impact Assessment) is required, the pilot should have one. Aisha's privacy counsel can run `/privacy-legal:use-case-triage` on the trial as described. After a PIA REQUIRED or DPIA MANDATORY result, the skill offers to start the assessment in the same conversation. It can also be run later with `/privacy-legal:pia-generation [activity]`.